**Reads, writes, and deletes compared in the Customer.io connector**

The Customer.io connector for Claude does not send every operation through a single tool. It separates reads, writes, and deletes so that the user can approve each kind independently.

| Operation | Tool | Safeguards stated in the connector's listing |
|---|---|---|
| Read | `cio_read_api` | It can be approved separately from writes and deletes. |
| Write | `cio_write_api` | Claude names the account and workspace and waits for a yes, and a dry run can preview the write. |
| Delete | `cio_delete_api` | Claude names the account and workspace and waits for a yes, and in Claude's apps every delete needs approval. |

Email work shows why the split is useful. With the connector, Claude can analyze deliveries, opens, clicks, and conversions and diagnose deliverability, which is work on existing results. It can also draft, QA, and publish emails in Customer.io's Design Studio, which changes the workspace. Separate tools let a user treat these kinds of work differently when giving approval.

Deletes are handled most strictly. In Claude's apps, the approval for a delete can't be set to always allow, so the user approves each one.

All three kinds of access depend on choices made at connection time. The user signs in with OAuth and selects the accounts, workspaces, and permission scopes then, and the Customer.io password never passes through Claude.